**Q: We set `availableModels` in our Claude Code managed settings on claude.ai. That restricts Cowork too, right?**

No. On Enterprise plans, claude.ai doesn't apply an `availableModels` list from server-managed settings to Cowork. Server-managed settings are the Claude Code configuration that Owners define under **Organization settings > Claude Code > Managed settings**, and `availableModels` is the list there that limits models.

Changing modes won't alter this. The list isn't applied to Cowork in organization-wide mode, where one configuration covers everybody, or in group-based mode, where each group of members can have its own configuration and a catch-all covers the rest.